**Worked Example: Reading an Unfamiliar `ant` Command Piece by Piece**

A teammate's notes contain this line for the `ant` CLI:

```bash
ant beta:sessions:events list --session-id session_01...
```

**Step 1: match it to the pattern.** Commands take the shape `ant <resource>[:<subresource>] <action> [flags]`. The resource comes first, the action second, and colons join nested resources. Simpler cases are `ant models list` and `ant messages create --model claude-opus-5-6 --max-tokens 1024 ...`. In the teammate's line, `events` is nested under `sessions`, the action is `list`, and `--session-id` is a flag.

**Step 2: account for the prefix.** `beta:` marks a resource in beta, a group that includes agents, sessions, deployments and environments. The missing `--beta` flag is not an oversight, because commands in this namespace send the appropriate `anthropic-beta` header automatically. `--beta <header>` is only for overriding that default, for example to opt into a different schema version.

**Step 3: look up the flags.** Appending `--help` to the subcommand shows its flags, and `ant --help` prints the full resource list.

```bash
ant beta:sessions:events list --help
```

**Step 4: browse the result.** Adding `--format explore` explicitly opens the interactive explorer, a fold-and-search TUI for large responses. Arrow keys fold and unfold nodes, `/` starts a search, and `q` leaves.

**Step 5: inspect the traffic.** The global `--debug` flag writes the full HTTP request and response to stderr. If the notes had included `--base-url`, another global flag, the command would use that address in place of the default API base URL.